# Code review: a managed-settings change meant to shut off Claude Code channels

**Change description:** "Block all channels for our Enterprise organization." Channels are the research preview feature in which an MCP server pushes events into a running Claude Code session.

```json
{
  "channelsEnabled": true,
  "allowedChannelPlugins": []
}
```

**Comment 1, blocking.** The empty array stops every channel plugin from registering through the allowlist, but it leaves a gap. A user can still get past it with `--dangerously-load-development-channels`, the flag for local testing. For Team, Enterprise, and Console sign-ins, the way to block that flag too is to leave `channelsEnabled` unset. Please remove the key.

**Comment 2, background.** Users cannot override either setting, but the two do different jobs. `channelsEnabled` is the master switch, which must be `true` before any channel delivers messages and which covers the development flag when off. `allowedChannelPlugins` only chooses which plugins can register once channels are enabled. The file as proposed fits a different goal: no allowlisted plugins, with local testing still possible.

**Comment 3, for a later rollout.** If we approve specific plugins in future, each entry is an object that names both the plugin and the marketplace it comes from:

```json
{
  "channelsEnabled": true,
  "allowedChannelPlugins": [
    { "marketplace": "claude-plugins-official", "plugin": "discord" },
    { "marketplace": "acme-corp-plugins", "plugin": "internal-alerts" }
  ]
}
```

Listing a plugin doesn't guarantee registration. If the `internal-alerts` server negotiates MCP protocol revision 2026-07-28, the channel fails to register even though it is on our list.